After revising a local Skill folder, a Python developer needs two things to ship the revision to the Claude API: the ID of the existing custom Agent Skill and the folder's full contents, including a `SKILL.md` whose `name` matches the Skill's current name. The Python SDK gathers the directory with the `files_from_dir` helper from `anthropic.lib`, and the method that accepts both inputs and returns the new version is `client.skills.versions.create`.

```python
from anthropic.lib import files_from_dir

client = anthropic.Anthropic()
new_version = client.skills.versions.create(
    skill_id="skill_01AbCdEfGhIjKlMnOpQrStUv",
    files=files_from_dir("financial_skill"),
)
```